`status.reason` accompanies a Safety Case whose `status.type` is `closed`, and its `type` names the cause:

- `responded`: Anthropic has your team's response.
- `window_ended`: no valid response reached Anthropic within 7 calendar days of `created_at`.
- `ended_by_anthropic`: Anthropic ended the case before that.

Anthropic's Safety Cases API, in beta within the Compliance API, always includes `status.reason` on a closed case. A Safety Case file in your own cloud bucket can have it as `null`. Anthropic can add close reasons, so accept values you don't know.